**Exporter, processor, provider: what goes inside what?**

*I'm trying to print Anthropic PHP SDK spans to the console and passed `new ConsoleSpanExporterFactory()` straight into `TracerProvider`. I think I've muddled the layers.*

Two things are missing: the factory's `create()` call and the span processor in the middle. Console output uses three nested OpenTelemetry objects. The innermost is the exporter returned by `(new ConsoleSpanExporterFactory())->create()`. It goes into `new SimpleSpanProcessor(...)`, and the processor goes into `new TracerProvider(...)`.

```php
use OpenTelemetry\SDK\Trace\SpanExporter\ConsoleSpanExporterFactory;
use OpenTelemetry\SDK\Trace\SpanProcessor\SimpleSpanProcessor;
use OpenTelemetry\SDK\Trace\TracerProvider;

$exporter = (new ConsoleSpanExporterFactory())->create();
$processor = new SimpleSpanProcessor($exporter);
$tracerProvider = new TracerProvider($processor);
```

Register `$tracerProvider` before the first Claude API call that should be traced, by ending an `Sdk::builder()` chain with `buildAndRegisterGlobal()`. Each span is then printed to the console.